**We run on Claude Platform on AWS. A teammate passed me a script that calls `/v1/organizations/usage_report/messages` and `/v1/organizations/cost_report`. Is that the right API for us?**

It isn't the one to use on your platform. Those two endpoints make up the Usage and Cost API, which is a legacy API. On Claude Platform on AWS, use the Usage and Cost Analytics API in its place. The Analytics API is in beta, and it reports usage and cost with more grouping and filtering dimensions than the legacy API, so base your reporting script on it.